"Updated prompt, score went up" is all the commit message says for a flat-pack furniture assembly helper that runs on the Claude API. The maintainer can't tell whether the edits are safe to merge.

An eval hill-climb (`/claude-api hillclimb`: run a fixed eval, read failures, change the code, rerun) ends in a report whose job is to make the diff trustworthy enough to merge. It lists each change that is applied to the codebase right now, and each one comes with its one-sentence "why" taken from `change.md`, the note written for the change during its round.

That reason has to be specific. "Reworded the system prompt" does not explain why a change helps. A useful line for this app would be: "Told the model to name parts by their printed letter, because failing answers described screws by size and graders couldn't match them."